`pause_turn` is the `stop_reason` that a Claude API response carries when the model has paused and can be resumed, which occurs in agentic flows. Its neighbor `tool_use` has a different meaning: Claude wants to call a tool, so the caller executes the tool and continues the conversation. The `stop_reason` field itself states why generation stopped. A Python SDK branch can separate the two:

```python
if response.stop_reason == "tool_use":
    ...  # execute the tool, then continue
elif response.stop_reason == "pause_turn":
    ...  # resume the paused turn
```